**`claude plugin validate`**

`claude plugin validate` is a terminal command that comes with Claude Code, Anthropic's command-line coding tool. It checks the manifest and the component files of a Claude plugin. Developers are meant to run it before they push the plugin. It is typed in the terminal:

```
claude plugin validate
```